Archiving or deleting a Claude Managed Agents session right after its idle event can fail with a 400, since the status may briefly remain `running`. A short wait fixes this: check up to 10 times with 200 ms pauses, about 2 seconds overall, and skip the archive (leaving the session to settle, or escalating) if nothing changes. The check is `sessions.retrieve()`, here in the TypeScript SDK's beta namespace:

```ts
let current
for (let n = 0; n < 10; n++) {
  current = await client.beta.sessions.retrieve(session.id)
  if (current.status !== 'running') break
  await new Promise(r => setTimeout(r, 200))
}
if (current?.status !== 'running') await client.beta.sessions.archive(session.id)
```